`authorization_token` can be left off a `github_repository` resource in Claude Managed Agents (beta), and the result depends on the repository's visibility. A private repository fails to clone, and that failure comes after the session has been created. A public repository clones normally and the agent can commit in its clone, but `git push` doesn't succeed.